`vpcId` is a CDK context value in the archived riv2025-long-horizon-coding-agent-demo that points a deployment at an existing VPC. If a CDK deploy runs without it, a new VPC gets created. The project's AWS account has a VPC limit, so its CLAUDE.md says to always pass the flag `-c vpcId=` with the existing VPC's ID, or to deploy with the Makefile target that does this automatically:

```bash
make deploy-infra
```